**I like watching a product get used before I try it myself. Did Anthropic line up any kind of live demo when it opened up Claude Duet?**

It did. In the December 10, 2026 announcement that took Claude Duet out of research preview, Anthropic scheduled a live webinar for Thursday, December 17 at 11 AM PT. The session was meant to show Claude Duet, Anthropic's proactive agent for work, in action, and it was to feature the team that built the product. Anthropic invited people to register for the webinar, and it pointed to its help center for more on how to get started.